# Annotated trace: one question, seen from both ends

A Claude Managed Agents (beta) session has a primary agent and a subagent named `translator`, which works in its own session thread. The primary agent delegates a document, and the subagent comes back with a question about terminology.

**What the primary thread shows.** The primary thread is the session-level stream, `/v1/sessions/{session_id}/events/stream`. Its two message events are:

1. `agent.thread_message_sent`. The primary agent handed out the task. `to_session_thread_id` and `to_agent_name` identify the translator's thread, and `content` holds the task. A later follow-up would use this same event type.
2. `agent.thread_message_received`. The subagent's question arrived. `from_session_thread_id` and `from_agent_name` identify the sender, and `content` holds the question. A report would arrive in the same form.

**What the translator's thread shows.** The task in line 1 appears there as `agent.thread_message_received`. Nothing is contradictory: the direction word is relative to whichever thread owns the stream being read. The message left the primary thread and arrived on the child.

**What lies between lines 1 and 2.** The primary thread is a condensed view that receives critical events proxied from other threads. It does not show the reasoning and tool calls that led the translator to ask. Those are on the translator's thread, which can be streamed at `/v1/sessions/{session_id}/threads/{thread_id}/stream` or listed. Because the question has already been asked, the list call fits: it returns all past events of the thread. In Python, with `thread` referring to the translator's thread:

```python
for event in client.beta.sessions.threads.events.list(
    thread.id,
    session_id=session.id,
):
    print(f"[{event.type}] {event.processed_at}")
```

Each printed line gives an event's type and its `processed_at` value.